**One thing to check in credit retry recovery code**

Anyone reviewing code that handles a credit token rejected by the Claude API should ask whether server tools could end up executing a second time. That repeat is the hazard to watch for in this kind of recovery. Claude Platform has a pattern built to avoid it: the application steps down through simpler retries and does not run server tools twice. The pattern appears in the example "Recovering from a rejected fallback credit retry."